Nadia automates release notes with a Claude Code session that has no interactive terminal. Partway through a run, her automation enables a plugin that bundles an MCP (Model Context Protocol) server for the changelog database and then issues `/reload-plugins`. The new tools never show up, although enabling the same plugin at her desk worked without a restart.

In general, enabling or disabling a plugin during a session makes Claude Code connect or disconnect that plugin's MCP servers when the change applies. Nadia has hit the exception. In a session without an interactive terminal, `/reload-plugins` neither connects nor disconnects plugin MCP servers, and such changes take effect in the next session. She should enable the plugin before the run begins, or start a new session after changing it. The same delay applies when her automation disables a plugin.